A bicycle-repair booking company uses Claude in two places: its support staff work in Claude Enterprise, and its customer chat runs on Claude Platform. One administrator wants the company's own Google Cloud KMS encryption to apply in both, and assumes the setup has the same shape in each.

Customer-managed encryption keys (CMEK) are scoped differently in the two products. Claude Enterprise applies CMEK across the entire organization and accepts a single key, so adding that key is the act that puts it to use. Claude Platform splits the job in two. The administrator first adds the key under **Encryption keys** in the Claude Console, and later attaches it to a chosen workspace as its own step.

Neither commitment is reversible. The Enterprise key can't be removed or replaced once added, and the same holds for a key attached to a Platform workspace.